On her first week at a logistics company, a new operations analyst needs two things: the place where warehouse issues get discussed, and the person who handles carrier contracts. She is not looking for a particular message, so a message search is the wrong starting point.

The slack-search skill in the partner-built Slack plugin (GitHub repository anthropics/knowledge-work-plugins) lists separate tools for these lookups. `slack_search_channels` finds Slack channels by name or description, which suits her hunt for the warehouse channel even if she only knows roughly what it is about. `slack_search_users` finds people by name, email or role, so she can look for the contracts person by role without knowing their name, or by email address if she has one.